**Working in Go, with a colleague on Java. What's the field called that fixes where a Claude Managed Agents agent's inference runs, and which values are legal?**

The API name is `inference_geo`. Go and C# spell it `InferenceGeo`, while Java and PHP use `inferenceGeo`. It sits beside the model's `id` in the object form of `model`, for example `{"id": "claude-opus-5-6", "inference_geo": "us"}`, and it takes one of two values: `"us"` or `"global"`.

Leave it out and the agent has no pin. Each model request then uses whichever default inference geo the workspace has at the moment that request is served. Not every model supports the field, and setting it on one that doesn't returns a 400 error. Claude Managed Agents is in beta.